**Is anything left once the tunnel's rollout or log checks pass?**

Usually one thing remains. Take an operator who edited the configuration of a Claude Enterprise MCP tunnel directly, deployed it, and saw the rollout finish on Kubernetes or the log checks pass on Docker Compose. That operator should now test the tunnel with a tool call. The instruction does not apply if the change was deployed as a step of another procedure that sent the operator to the deploy steps.